Claude Code, Anthropic's agentic coding tool for the terminal and IDE, tightened its path checks in version 2.1.327. Two things changed in that release. The checks began refusing some symbolic links, and the rule for what counts as inside a working directory was revised. As a result of the second change, some paths now ask for permission. Both entries in the changelog say "some": neither applies to every symbolic link or every path.